**Same model, same system prompt, same tools, and the cache still diverged**

I kept all three identical between two beta Messages API calls, yet diagnostics gave me `BetaCacheMissMessagesChanged`. Of course the messages changed, the conversation got longer! What is it complaining about?

**Answer:** A longer conversation is not what this reason describes. In the beta Messages API, `diagnostics.cache_miss_reason` explains why the prompt cache could not fully reuse the prefix of the request identified by `diagnostics.previous_message_id`. It is `BetaCacheMissMessagesChanged` when `model`, `system`, and `tools` match that previous request, but `messages` differ in an earlier entry instead of only having entries appended. Something that was already in the history is different in your second call. Compare the two `messages` arrays from the first entry onward to find the turn that no longer matches.